A coding assistant built on the Claude API generates long files while developers watch the screen. The team has already cached the prompt, enabled streaming and trimmed the output. Users still want faster generation, and the team is reluctant to move to a smaller model that might write worse code.

Fast mode fits this position. It is set with the `speed` field on a request, and it runs the same model with faster output at a higher price. It buys speed with dollars and leaves capability in place. For that reason it comes first among the latency tradeoffs, ahead of lower effort, a different model or turning thinking off.

The team reads the current fast mode documentation for availability, accepted values and pricing, then measures it on their own workload and eval. The added cost counts against whatever cost limit they have set.